The `service_tier` parameter of the Claude Messages API accepts two values and sets which service tiers a request may use. With `"auto"`, the default, the request uses Priority Tier capacity if available and falls back to your other capacity if not. With `"standard_only"`, it uses standard tier capacity alone, which helps when you don't want to spend Priority Tier capacity. Priority Tier is legacy and needs an existing commitment, which is no longer sold.

```python
import anthropic

client = anthropic.Anthropic()
message = client.messages.create(
    model="claude-opus-4-8",
    max_tokens=1024,
    messages=[{"role": "user", "content": "Hello, Claude!"}],
    service_tier="standard_only",
)
```